Each time a home-aquarium app's local server gains a tool, such as a new heater control, the developer adds another branch to a dispatcher that runs whatever Claude asked for and sends back the result.

That dispatcher can be deleted. The app manages its own Model Context Protocol (MCP) client, so the Anthropic SDK's client-side MCP helpers apply. In Python, `async_mcp_tool(tool, mcp_client)` converts one MCP tool into a Claude API tool and is called once per tool. The SDK's tool runner, `client.beta.messages.tool_runner()` in the beta namespace, then executes the tools automatically. Here `client` is an `AsyncAnthropic()` instance and `mcp_client` is an initialized MCP session:

```python
from anthropic.lib.tools.mcp import async_mcp_tool

tools_result = await mcp_client.list_tools()
runner = client.beta.messages.tool_runner(
    model="claude-opus-5-6",
    max_tokens=1024,
    messages=[{"role": "user", "content": "Is the tank too warm?"}],
    tools=[async_mcp_tool(tool, mcp_client) for tool in tools_result.tools],
)
final_message = await runner.until_done()
```

The helpers ship in the `anthropic[mcp]` extra, which needs Python 3.10 or later.